# Test Plan for a Client That Consumes Multiagent Events

These cases exercise a client for multiagent sessions in Claude Managed Agents (beta). A coordinator agent runs in the primary thread, whose events form the session-level stream, and each subagent runs in a child thread with a separate stream.

**Case 1: delegation on the primary stream.** Feed `agent.thread_message_sent` with `to_session_thread_id`, `to_agent_name` and `content`. Expect the label "coordinator sent a task or follow-up".

**Case 2: inbound message on the primary stream.** Feed `agent.thread_message_received` with `from_session_thread_id`, `from_agent_name` and `content`. Expect "report or question from an agent". The client must not look for `to_` fields on this event, nor for `from_` fields on the sent event.

**Case 3: the same events on a child stream.** Expect neither label above. Direction is relative to the thread whose stream delivers the event, so the coordinator-centered labels are valid on the primary stream alone.

**Case 4: workflow membership.** Feed `session.thread_created` twice, once with a run id in `workflow_run_id` and once with `null`. Expect the first thread to be filed under that dynamic workflow run and the second to be filed as a non-workflow thread.

**Case 5: two kinds of idle.** Feed `session.thread_status_idle` for a thread awaiting input, then for one with `stop_reason: budget_reached`, meaning it paused at the session's shared budget. Expect different handling. The parser written for `session.status_idle.stop_reason` should be reused, as the shape is identical.

**Case 6: previews on two connections.** Open two child streams with the opt-in that the session-level stream also accepts:

```
GET /v1/sessions/{sid}/threads/{tid}/stream?event_deltas%5B%5D=agent.message
```

Expect a separate accumulator (the buffer that assembles text fragments) for each connection, previews of plain assistant text and nothing else, and a read loop that exits on `session.thread_status_idle`.